**Q: Base64 is just an encoding, so returning it from a tool can't matter to Claude Fable 5.1, right?**

It can matter. Claude Fable 5.1 runs safety classifiers, and base64-encoded data that a tool returns into the model's context is one of the situations that make a false positive more likely. A false positive is a benign request that gets blocked by mistake, and the Claude API signals the block with `stop_reason: "refusal"`. Anthropic's recommended fix is to remove the tools that return base64 data. If an agent on Claude Fable 5.1 sees unexplained refusals during ordinary coding work, go through its tool list, find any tool whose output lands in the context as base64, and take it out.